Consider a user who gets a new email address partway through the period you are analyzing. Matching Compliance API activities to security information and event management (SIEM) records by email depends on a value that has changed. The account also has an identifier that stays fixed through email and display name changes, is opaque, and is consistent across all Compliance API endpoints and activity payloads. That identifier is `user_id`, and it should be the primary join key in place of `email_address`.